**Q: MegaScenes Image Generator plugin for Claude: what outside service does it connect to?**

It connects to megascenes.com. The plugin includes a connector, meaning a component that links to an external service, named Image Generator Megascenes, and megascenes.com is the destination given for it in the Claude plugin marketplace. That connector is one of two items listed as included. The other is `shape-composition-megascenes`, which covers assembling a geometric pattern tile with MegaScenes. MegaScenes makes the plugin, and the pattern tiles it assembles are saved in the user's MegaScenes library.